The Product Legal Currency Watch (`references/currency-watch.md`), a list of fast-changing legal areas in the claude-for-legal product-legal plugin, opens with a staleness check. A skill that reads the file is told to look at the last-verified date first. If that date is more than 90 days old, the file counts as stale and each entry must be verified before anyone relies on it. In that case Claude is to say: "The currency watch was last verified [date] — [N] months ago. I'm using it as a checklist of areas to search, not as a source of current status."